Resumable Messages is offered on seven platforms, and its status is beta on each of them. They are the Claude API, Amazon Bedrock, Amazon Bedrock (bedrock-runtime), Claude Platform on AWS, Claude Models on Google Cloud (Anthropic managed), Claude Models on Google Cloud (Google managed), and Microsoft Foundry. Both Bedrock options exclude AWS GovCloud, and bedrock-runtime supports the feature through InvokeModel only, not Converse.